Progressive disclosure is the three-tier loading model used by Claude Skills, the packages of instructions, code and resources that give Claude specialized capabilities. The first tier is metadata, the skill's name and description, which is what Claude sees at the start. The second tier is the full instructions, under 5k tokens, which load when the skill is relevant. The third tier is linked files, additional resources that load only if they are needed.